A banking associate finishes a company profile for a deal team and goes looking for two things in the working folder: consensus figures and the company's history of transactions.

With the S&P Global plugin's tear-sheet skill (GitHub repository anthropics/financial-services), an IB/M&A run is assigned only the second. The skill stores retrieved data in intermediate files, and each file lists the audiences that use it.

`/tmp/tear-sheet/consensus.csv` is used only for Equity Research tear sheets. Its columns are:

```
metric,fy_year,value,source
```

`/tmp/tear-sheet/ma-activity.csv` is used only for IB/M&A and Corp Dev (corporate development) tear sheets. Its columns are:

```
date,target,deal_value,type,rationale,source
```

Because files not relevant to an audience need not be created, the associate should expect the deal file and may see no consensus file. Sales/BD tear sheets use neither one.